Public, private, formatted, linked and threaded messages all follow one sequence in the Zoom plugin's Windows Meeting SDK chat example, found in anthropics/knowledge-work-plugins. Text, recipient and message type are set through `SetContent`, `SetReceiver` and `SetMessageType`; `Build()` turns those settings into an `IChatMsgInfo*`; and `SendChatMsgTo(msgInfo)` sends it. The example confirms that the chat controller, the builder and the resulting message are non-null before touching each one. The object that collects the settings is the `IChatMsgInfoBuilder` returned by `GetChatMessageBuilder()` on `IMeetingChatController`.

```cpp
IChatMsgInfoBuilder* builder = g_chatController->GetChatMessageBuilder();
if (!builder) return;

builder->SetContent(message);
builder->SetReceiver(userId);
builder->SetMessageType(SDKChatMessageType_To_Individual);

IChatMsgInfo* msgInfo = builder->Build();
if (msgInfo) {
    SDKError err = g_chatController->SendChatMsgTo(msgInfo);
}
```